**Q: Two things before I lock down Claude Desktop. If I turn off Cowork, do people's tasks vanish? And if I turn off the model catalog, where do the names in the model picker come from?**

Claude Desktop v2.37337.1 (2026-10-13) changed both behaviors.

With the managed configuration key `coworkTabEnabled` set to `false`, Cowork tasks stayed listed in the sidebar and opened read-only. On earlier releases they disappeared, which may be what you have heard about. Users on v2.37337.1 could still open and read their existing tasks.

With `modelCatalogEnabled` set to `false`, the picker names, descriptions and effort options came from the catalog bundled with the app.